A grocery price-comparison app checks twelve store chains for prices and twelve for opening hours. Its developer planned one saved helper per chain per job, 24 in all, and then learned that the lead agent's helper list could not hold that many.

A Claude Managed Agents (beta) roster holds up to 20 unique agents, but the coordinator may spawn multiple copies of each. Two entries are enough, with the chain named in each delegated task. In Python:

```python
multiagent = {
    "type": "multiagent_20261001",
    "subagents": {"type": "enabled",
                  "predefined_agents": [price_checker.id, hours_checker.id]},
}
```

Each copy runs in its own thread, and threads run in parallel in the same container. A separate limit applies to them: a session has at most 25 child threads, idle ones included. The 24 planned here fit, and a longer session can archive finished threads to make room.